Sam, a product manager, has a status doc due and a fresh analytics export in CSV form. He has heard of people having Claude chart academic surveys and wonders whether the same approach suits his usage numbers.

It does. Asking Claude to chart data and flag surprises works on any data a person is about to write about, such as results before a report or exported analytics before a status doc. Sam uploads the CSV in the Claude app, on web or desktop at claude.ai. He asks for a correlation matrix, a grid of how each pair of variables relates, and adds "flag anything that surprises you." That line gets him interpretation alongside the chart.

Before a flagged pattern goes into the doc, Sam checks it with follow-up prompts, since a striking cell may be real, a confound or a quirk of the sample.